For an automatic tool-calling loop against the Claude API in Java, two builders are nested. The inner `MessageCreateParams` builder describes the opening request: model, token limit, user message and tools, added with `addTool`. The outer `ToolRunnerCreateParams` builder wraps it and caps the iterations with a long value, `10L` below. Passing the result to `client.beta().messages().toolRunner` yields an iterable `BetaToolRunner`, which is a beta feature. The code assumes an existing `getWeather` tool.

```java
MessageCreateParams first = MessageCreateParams.builder()
    .model(Model.CLAUDE_OPUS_5_6)
    .maxTokens(1024)
    .addUserMessage("What's the weather in San Francisco?")
    .addTool(getWeather)
    .build();

BetaToolRunner runner = client.beta().messages().toolRunner(
    ToolRunnerCreateParams.builder().initialMessageParams(first).maxIterations(10L).build());

for (BetaMessage message : runner) { /* loop body */ }
```